Tomás is a junior front-end developer building staff profile pages for a client whose pictures live in Cloudinary. He knows how each portrait should look on the page, but he keeps getting the image address wrong when he writes it by hand, and he would rather just describe the result.

The Cloudinary plugin for Claude includes a transformations skill for this job. The skill builds Cloudinary delivery URLs from natural language, and it also validates them. Tomás therefore supplies a plain description instead of composing the URL himself.

To use it, he installs the plugin, authorizes via OAuth to connect his Cloudinary account, and asks Claude for what he needs. The plugin's listing offers an example request close to his case: "Generate a transformation URL that crops to 400x300 with face detection and auto quality".